The Customer support agent use case guide on Claude Platform covers building a support chatbot with Claude, and a single chatbot of this kind can help customers across many languages. Multilingual support, available on every Claude model, makes that possible. When customers choose their language at runtime, the application should interpolate that choice into the system prompt instead of leaving Claude to infer it from the message.